# What Claude Code Is Told to Do, in Sequence, When It Sets Up τ-bench

The file `rightmodel/TAU_BENCH_SETUP.md` in anthropics/cwc-workshops installs tau2-bench, Sierra's tool-use benchmark. It includes instructions addressed to Claude Code for attendees who delegate the job.

**Before executing anything.** Claude Code makes a single `AskUserQuestion` call covering two preferences: the installer (`pip` in a fresh venv, or `uv`) and the clone location, which defaults to a `tau2-bench/` subfolder of the current directory. The operating system is detected from the environment, not asked about. The guide's commands are then adapted to the answers instead of being run verbatim.

**At the Python check.** `python3 --version` comes first. If the result is neither 3.12 nor 3.13, Claude Code lists existing interpreters with `which -a python3`, `uv python list` and `pyenv versions`, and chooses the qualifying one that needs the fewest workarounds. Should nothing qualify and a download follow, `python3.12 --version` must confirm that it runs, since blocked binaries die with SIGKILL (exit 137) and no explanation.

**At the API key.** Asking the user to paste `ANTHROPIC_API_KEY` into chat, or writing it to a file with `echo` or `printf`, would leak it into the transcript. A programmatic check that reports only `set` or `missing` replaces the question. A set key goes into `.env` through a small Python snippet that never prints it. A missing key means copying `.env.example` to `.env` and leaving that line for the user to edit, with no offer to read it from elsewhere.

**During a run.** Claude Code should not tail `results.json`, which holds `"simulations": []` until the whole run ends. For a backgrounded run it waits for the process to exit:

```bash
until ! pgrep -f "tau2 run" > /dev/null; do sleep 3; done
```